The JS/WASM URL override is an optional input to the Zoom Probe SDK. The Zoom plugin's Probe SDK runbook lists it among the inputs to confirm, under one condition: when comprehensive network diagnostics are wanted, the developer should verify the strategy for this override. The runbook's lifecycle list shows a call with `jsUrl` and `wasmUrl` parameters:

```js
startToDiagnose(jsUrl, wasmUrl, config, statsListener)
```

The runbook belongs to the partner-built Zoom plugin in Anthropic's knowledge-work-plugins repository.